A university lab writes to the maker of a literature-review tool: "We opened your approval link to pay from our other Claude account, but it isn't in the list."

This is expected with Linked billing in Claude Platform OAuth (beta, so behavior can change). While a customer is linked, the approval page offers only the Claude organization that's already linked. To switch, unlink the customer, then send them to approve again with the same user profile and the same scope, and have the person approve for the other organization. If the lab already unlinked your app on its Linked platforms page, skip your own unlink.

Requests that bill the lab are refused from the unlink until you exchange the new approval's code. Start when an Admin or Billing member of the other organization is ready to approve.